**We get off customer calls with pages of notes and they never make it into Productboard. If I paste them into Claude, can it file them for me?**

That is one of the uses the Productboard connector's marketplace listing describes. According to the listing, when you share a customer email or call notes, Claude logs them as feedback, so Productboard stays current. Productboard is the product management platform where teams capture customer feedback, plan features and initiatives, and write specs, and the connector lets Claude work directly with that data. For it to work, a Productboard workspace admin needs to have turned on MCP access, and Claude sees only what you can see in Productboard.